Registering an AWS KMS key with the Claude API requires neither an AWS region nor an IAM role. If no region is given, it is worked out from the key's ARN in `kms_arn`, and any role ARN sent is ignored because that field is deprecated. A minimal AWS `provider_config` for `POST /v1/organizations/external_keys` can therefore skip the optional `region` and should drop `role_arn`.

```json
"provider_config": {
  "kms_arn": "arn:aws:kms:us-east-1:111122223333:key/abcd1234-5678-90ab-cdef-000011112222",
  "type": "aws"
}
```